**I'm not an admin, just a regular member of the channel. Can I see what Claude Tag has scheduled here, and turn something off?**

Yes. Anyone in a channel can see Claude Tag's standing work there, with no admin role needed. Ask in the channel:

```text
@Claude what triggers do you have set up in this channel?
```

Claude replies with the channel's scheduled jobs and watches. Anyone in the channel can then ask it to disable one, so you can name the job you want turned off. The organization-wide view of routines is separate: it lives on the **Scheduled work** tab of the Activity page in admin settings, which opens only for Owners of the Claude organization.